**Generating types from the sample response: anything the sample hides?**

*I'm deriving a schema for Compliance API chat messages from Anthropic's example JSON. It shows `files`, `generated_files` and `artifacts` only as populated arrays.*

It hides the nulls. Each of those three fields can be `null` in a Get chat messages response, and the example simply omits the ones that are, so mark all three nullable. A message carries its text content and, only when present, uploaded files (typically on user messages), tool-generated files, and artifacts that the assistant produced or updated (typically on assistant messages). In Python, with `message` as one parsed entry of `chat_messages`:

```python
files = message.get("files") or []
generated = message.get("generated_files") or []
artifacts = message.get("artifacts") or []
```

The endpoint is available to Claude Enterprise organizations only.